**Briefing: the Colibird plugin for Claude Code**

Colibird is a plugin listed in the Claude marketplace, at claude.com/marketplace/plugins/colibird. It supplies skills for Claude Code, and its listing describes two kinds of work that those skills support: reading a user's material and drafting replies.

*Reading.* The skills help Claude Code read six kinds of content:

- Mail
- Calendar
- Teams
- OneDrive
- files
- Office documents

The listing places this material on the user's own computer, which can be a Mac or a Windows PC.

*Drafting.* Colibird's skills also help Claude Code write replies. The listing's phrase is "draft replies for you to send," so Claude Code prepares the text and the user is the one who sends it.

*Connection.* Claude Code reaches the user's content through Colibird's connector, which is named LMCP. The skills work by way of this connector.

*Requirement.* The listing ends with one condition: "Requires the LMCP app." A person who wants Claude Code to read mail or documents through Colibird, or to draft replies with its skills, needs that app in addition to the plugin.